A `StringEquals` condition on `kms:EncryptionContext:anthropic:compartment_uuid` acts as the workspace list for encryption and decryption in an AWS KMS key policy for a customer-managed encryption key (CMEK) on Claude Platform on AWS. Its values are compartment IDs, one per permitted workspace, and workspaces that already have the key must be among them.

```json
"StringEquals": {
  "kms:EncryptionContext:anthropic:compartment_uuid": ["<COMPARTMENT_UUID>"]
}
```

Remove this entry, leaving the neighboring `ArnLike` entry on `aws:SourceArn` in place, and every workspace in the AWS account can use the key.